In a news-summarizing service built on the Claude API, the retry code crashes. It expects every refusal to include a value to pass along to the second model, and sometimes that value isn't there.

The value is the token from fallback credit, a beta feature that credits a retry for what the first model read from its cache. A refusal doesn't always have one, and when it doesn't, the code should retry without it.

How the token is absent points to the cause. If the field is missing altogether, send the `fallback-credit-2026-07-01` beta on the first request, the one that might be refused. If the field is present but `null`, the most common cause is that the request read nothing from the cache. The service should handle both cases and still send the retry.